**Someone mentioned a "Claude API skill" at a meetup. I'm new, so what is it, and does it cover agents or only plain messages?**

It covers both. The Claude API skill is an open-source Agent Skill that Anthropic released on April 29, 2026. It gives Claude up-to-date reference material for building on the Messages API and on Claude Managed Agents, across eight languages. There were two ways to get it at release. It came bundled with Claude Code, and it was also published on GitHub in the `anthropics/skills` repository under `skills/claude-api`:

https://github.com/anthropics/skills/tree/main/skills/claude-api